Whenever a Zoom RTMS client receives a message with `msg_type` 12, it has to send back one with `msg_type` 13; the Zoom Plugin for Claude states that this exchange is not optional. The plugin's sample reply copies the incoming timestamp, as in `ws.send(JSON.stringify({ msg_type: 13, timestamp: msg.timestamp }))`. The server-to-client ping is named Keep Alive Request, the client-to-server pong is Keep Alive Response, and the pair forms the RTMS heartbeat.